Impressions, views, time spent and downloads are the figures available from Claude for one flipbook collection on Flipsnack, optionally with a date range and a per-page breakdown. Two other scopes exist besides the single collection: analytics for an individual reader of a collection, and account-wide totals. All three are read through the Flipsnack connector, which is listed in the Claude marketplace.